**Check, set, pass on: modifying requests before they reach Claude**

Three steps stamp a workspace ID onto outgoing PHP requests: test whether `anthropic-workspace-id` is present with `hasHeader()`, add it with `withHeader()` if not, and return the result of `$next($request)`. A closure doing this is what the Claude API PHP SDK calls middleware. It is wrapped in an array and passed as the `'middleware'` request option.

```php
use Anthropic\Client;
use Psr\Http\Message\RequestInterface;
use Psr\Http\Message\ResponseInterface;

$client = new Client(requestOptions: ['middleware' => [
    function (RequestInterface $request, callable $next): ResponseInterface {
        if (!$request->hasHeader('anthropic-workspace-id')) {
            $request = $request->withHeader('anthropic-workspace-id', 'wrkspc_...');
        }

        return $next($request);
    },
]]);
```